Hookify `bash` event rules match Bash command patterns, and the writing-hookify-rules skill in Anthropic's hookify plugin groups common regexes for them into three categories. Dangerous commands include `rm\s+-rf`, `dd\s+if=` and `mkfs`. Privilege escalation includes `sudo\s+` and `su\s+`. Permission issues include `chmod\s+777` and `chown\s+root`. Several patterns can share one rule when joined with `|`, the regex OR.

```markdown
---
event: bash
pattern: sudo\s+|rm\s+-rf|chmod\s+777
---

Dangerous command detected!
```